Swapping "briefly" for "concisely" in the prompt of a museum audio-guide writer on the Claude API seems harmless, and its developer wants to give the tweak a full eval run.

In eval hill-climbing (run the eval, change the app, rerun, then keep or revert), that run would teach him little. The noise floor is the amount the score moves by chance, and a change with a smaller effect ends up kept or reverted largely by luck. A round is therefore reserved for a change big enough for the eval to see. The same test applies to proposals from an analyzer subagent and to changes written directly without one.

There is one exception. If the user asked for a fix by name, it still gets its round, and the round's status message says so when the result is expected to land inside the noise floor.